# Design note: values the Claude Compliance API feed leaves out

A service that stores records from `GET /v1/compliance/activities`, the Claude Compliance API activity feed, should plan for fields that name a thing without revealing its content, and for fields whose absence has a meaning.

**Setting names without values.** A vault is a workspace-scoped container on the API platform for credentials that agents use to reach external tools. Its update record, `platform_vault_updated`, identifies the vault by `vault_id` and can list `updated_fields` such as "display_name" or "metadata". The array holds names only, so a before-and-after column cannot be filled from it.

The credential counterpart, `platform_vault_credential_updated`, works the same way and is keyed by `credential_id` together with `vault_id`. An entry of "auth" in its optional `updated_fields` says that this setting was included in the update. The value itself is not recorded, and neither are those of "display_name" or "metadata".

**A field that is always empty.** The `platform_webhook_endpoint_created` object defines a `url` string, but the destination URL of the new webhook endpoint is not recorded. Storage should be keyed on `webhook_endpoint_id` (for example "wep_01HX...") and should never use `url` to tell endpoints apart.

**A field whose absence is informative.** Besides `workspace_id`, the `platform_workspace_created` record can carry `name`, `display_color` (a hex code like "#ACA1CC") and `external_key_id`. The last is the tagged ID of the customer-managed encryption key that the workspace uses. A workspace without such a key has no `external_key_id`, so the schema must allow that column to be empty.